A release dashboard shows several agents checking pull requests, and one row seems stuck. The developer wants the row to read "waiting for you" whenever a helper agent has paused for a human.

Claude Managed Agents (beta, header `managed-agents-2026-04-01`) reports this on the primary thread, which is the session-level event stream of a multiagent session. A subagent waiting on your client shows up as a `session.thread_status_idle` event whose stop reason is `requires_action`:

```json
{
  "type": "session.thread_status_idle",
  "id": "sevt_01ABC...",
  "session_thread_id": "sthr_01DEF...",
  "agent_name": "code-reviewer",
  "stop_reason": {
    "type": "requires_action",
    "event_ids": ["sevt_01XYZ..."]
  }
}
```

The dashboard can pick the row using `session_thread_id`, label it with `agent_name`, and read `stop_reason.event_ids` for the IDs of the pending events. Checking `stop_reason.type` matters, because the idle event alone only says the agent is awaiting input; the stop reason says why.